When Fatima browses the resources her own Model Context Protocol (MCP) server exposes, the refund playbook appears under its file name with a blank summary, and every file is labelled as plain text. She had been planning to type titles into a separate config file.

SEP-2640, the MCP Skills Extension (created 2026-04-23, status Final), says where those values come from. A skill is a directory whose `SKILL.md` begins with YAML frontmatter. For each `skill://<skill-path>/SKILL.md` resource, `mimeType` SHOULD be `text/markdown`, and `name` and `description` SHOULD be set from the matching frontmatter fields. For `skill://acme/billing/refunds/SKILL.md`, given this frontmatter:

```yaml
---
name: refunds
description: Process customer refund requests per company policy
---
```

the resource's `name` is `refunds`, which also equals the final skill path segment, and its `description` is that sentence. Other files in the skill use the `mimeType` appropriate to their content.